A trivia-game backend writes its questions with Claude Opus 4.5. To cut down on odd word choices, a developer once added `top_k` to every request. The product owner now asks whether the questions can be counted on to carry Anthropic's mark for AI-generated text.

They can't while that setting stays. As of November 16, 2026, text generated by Claude Opus 4.6, Claude Opus 4.5, Claude Sonnet 4.5 and Claude Haiku 4.5 carried Anthropic's text watermark on supported platforms. If a request to one of those models set `temperature`, `top_p` or `top_k` to a non-default value, the text might not carry it.

The developer should leave all three parameters at their defaults. The platform matters as well, and the Help Center article "How Claude marks AI-generated content" lists the supported ones.